**Authorization endpoint in a Tunnel OAuth configuration**

**Authorization endpoint** is the Tunnel OAuth configuration field that takes the sign-in URL for a connector on a Claude Enterprise MCP tunnel. It matters when sign-in redirects members to a tunnel address that doesn't load. Members' browsers need a sign-in URL they can reach, so choose how Claude finds the OAuth endpoints and use that method. If the method is a Tunnel OAuth configuration, set this field to the reachable sign-in URL.